**If design-space-explore only supports Fusion, why does the manifest bother to record which CAD backend was used?**

The field is there so the handoff format can stay stable. The design-space-explore skill in Claude for Manufacturing has one CAD implementation, Autodesk Fusion, placed behind one interface. That interface is described in `reference/cad-adapter.md`, which also covers the connector behaviors that break a naive script. The skill records the backend as `cad_backend` on the manifest, the per-variant record it hands to the `trade-study-report` skill. With that field in place, a second CAD connector can drop in later without a change to the contract.